**Q: More explanation is safer, right? Claude's draft of my Agent Skill spells out basic business terms, and I'm inclined to keep them just in case.**

Cut them. Once Claude A (the instance helping you author the Agent Skill) has produced a draft, review it for conciseness and check that it hasn't added unnecessary explanations of things Claude already knows. The extra text has a cost: after Claude loads `SKILL.md`, every token in it competes with conversation history and other context. You can have Claude A make the cut with a direct request:

```text
Remove the explanation about what win rate means - Claude already knows that.
```

Keep the context that Claude doesn't already have, such as your table schemas or a rule about filtering test accounts.